**Which block types should my parser match for Skill output files?**

*I'm writing a typed response parser for Agent Skills. What is the exact chain of `type` values down to a generated file's ID?*

There are three levels in the Claude Messages API response. Among the top-level content blocks, match `bash_code_execution_tool_result`. That block's `content` has the type `bash_code_execution_result`, and its own `content` is a list of `bash_code_execution_output` blocks, each carrying one `file_id`. With the Python SDK, the traversal looks like this:

```python
def extract_file_ids(response):
    file_ids = []
    for item in response.content:
        if item.type == "bash_code_execution_tool_result":
            content_item = item.content
            if content_item.type == "bash_code_execution_result":
                for file in content_item.content:
                    file_ids.append(file.file_id)
    return file_ids
```

The IDs are references only. Pass each one to the Files API to download the actual document.